**Enterprise Admin Console and Claude for Microsoft 365**

The Enterprise Admin Console can manage Claude for Microsoft 365, the set of Claude add-ins for Excel, PowerPoint, Word, and Outlook. The option is open to organizations that manage Claude Desktop from the Enterprise Admin Console: they can manage the Office add-in there too. Doing so has its own requirements, along with steps for admins and for members.